A customer service lead scanning the quality register needs two quick answers for each entry: has the report been signed off, and did any bad parts get out to a buyer? Two required fields in the claude-for-manufacturing plugin's quality register record, both written by `ncr-writeup`, supply them.

`approval_state` is copied from the nonconformance report (NCR) at the time of writing and is one of `draft`, `approved` or `rejected`. It shows the state as it stood when the row was written. `customers` is a list of the affected customers taken from containment, and it is an empty list when no parts reached a customer.

```yaml
customers: ["Example Hydraulics"]
approval_state: approved
```

Here the NCR was approved and one customer was affected.